**One reported cause, several real edits**

A request can alter the system prompt, reword the opening message and drop a content block all at once. On a Claude API model with preserved thinking, such as Opus 5.5+, these changes invalidate later thinking blocks, yet the response does not enumerate them. It points at the earliest edit alone, taken from the first block that failed, so the named cause should not be read as the full inventory. The sign that more edits exist is the kind value `multiple`, reported along with the cause in the diagnosis header.